Can a self-hosted Claude Managed Agents server use a model that didn't exist when the server's version was released? It can. Depending on where the server sends its model calls, the job ranges from usually nothing at all to adding the model to the server's settings, and if a setting does change, the servers have to be restarted. The value that tells you which case applies is `inference.provider`.